**Q: My feature branch has fallen way behind. Can I just ask Claude in a comment to rebase it, or merge the other branch in for me?**

Plan on doing that yourself. Claude Code Action instructs Claude not to merge branches, not to rebase, and not to perform other git operations beyond pushing commits. The documentation files this under "Perform Branch Operations" in its list of what Claude cannot do, and it words the limit as an instruction given to Claude. Pushing commits is the git work the action expects from Claude, so it can still commit code changes to the branch it was set up on, while merging and rebasing remain with you.